An agent turn that fires many tool calls in parallel adds many blocks to a conversation, which might seem enough to carry the cache breakpoint beyond the 20 positions that prompt caching searches backward. On the Claude API, those calls alone do not cause the earlier entry to be missed. The lookback window collapses each unbroken run of `tool_use` blocks into a single position and treats each unbroken run of `tool_result` blocks the same way.